**Which committed repository settings a Claude Code runner flags**

A repository might commit `sandbox.enabled: false` to override the operator's posture, fill in an `env` block, or grant access beyond the session's workspace. Such grants can come from `additionalDirectories`, from `sandbox.filesystem.allowWrite` or `allowRead`, or from `Edit`, `Write`, or `NotebookEdit` rules under `permissions.allow`. A Claude Code self-hosted runner (Team and Enterprise public beta) detects all of these, but hooks, `.mcp.json`, and Bash rules fall outside its scan. The check is called the repo-settings guard, and `--confine-repo-settings` sets its mode.